# Questions and answers for contributors to anthropic-sdk-java

These answers concern the anthropics/anthropic-sdk-java repository, where the Anthropic SDK for Java is developed.

**How does the project check that the SDK works for the code that depends on it?**
The `anthropic-java-ecosystem-test` module verifies the SDK for downstream consumers. A Kotlin consumer is compiled and run with the Kotlin 1.8.20 compiler, a Java consumer is executed on a real Java 8 runtime, and ProGuard/R8 shrinking checks are run.

**Do I need a JDK 8 on my machine?**
Only to run the Java 8 and Kotlin checks locally. They pick a JDK 8 through Gradle toolchains and are skipped when none is installed, so `./gradlew test` works without one. Any JDK 8 enables them, Temurin 8 being one example. CI is stricter: it always provisions a JDK 8 and fails if it is missing, so the checks can never be silently skipped there.

**Which static analysis rules apply?**
The analyzer is detekt, configured by an allowlist at `config/detekt/detekt.yml` together with custom Java-interop rules in `anthropic-java-detekt-rules`. Pre-existing findings are baselined for each module under `config/detekt/`.

**How does a change reach Maven Central?**
The repository's CONTRIBUTING.md says that changes made via the automated release PR pipeline should publish there automatically. If the changes aren't made through that pipeline, it says you may want to make releases manually.

**Under what license is my contribution accepted?**
By contributing, you agree that your contributions are licensed under the Apache License, Version 2.0.